A penetration tester is using Claude Code on a security exercise when a message tells her that a program is unavailable because of how the session retains data:

```
The Cyber Verification Program is not available with the data retention setting of this session
```

The Cyber Verification Program is not available with every data retention setting, and Claude Code shows this message when the current session's setting is one the program is unavailable with. The stated cause is the session's data retention setting, so that is the item she should look into or raise with whoever manages it, instead of rephrasing her request. The Cyber Verification Program is covered in the support article on real-time cyber safeguards on Claude, at https://support.claude.com/en/articles/14604842-real-time-cyber-safeguards-on-claude.